In a Claude response, `input_transformations` is the field that reports replayed thinking blocks that were dropped. It is tied to a beta: the response includes it only if `thinking-binding-controls-2026-08-01` arrived at the platform serving the request.

```
anthropic-beta: thinking-binding-controls-2026-08-01
```

When the name was lost on the way, for instance because it was sent as a header to Amazon Bedrock's InvokeModel API (which reads betas from the request body), the field is absent and drops happen silently. That silence says nothing about whether the conversation history was edited.